**Who counts the usage, and in what unit?**

Management at a ski resort gave the trail-conditions chatbot $300 a month, and its developer wants to compare real consumption with that figure without adding up tokens by hand. The chatbot calls Claude Models on Google Cloud (Anthropic managed), the Anthropic-run Claude API reached through a Google Cloud project.

Anthropic does the metering and passes the result to Google Cloud as Claude Consumption Units. One unit equals $0.01 USD, so $300 corresponds to 30,000 units.

For a quick look, the developer opens the **Usage** and **Cost** pages in the Claude Console. For an automated check, the Usage and Cost Analytics API (beta) returns the data to code. Its endpoints use the base URL without the workspace, and among the three predefined IAM roles only `roles/claude.admin` allows the usage and cost calls.